At an online grocer, the infrastructure team keeps plain Kubernetes manifests in a repository and applies them through kustomize overlays. An engineer there wants Claude to reach the internal stock servers without running `helm install` against the cluster.

MCP Tunnels (private beta), which connects Claude to MCP servers in a private network, supports this through the Helm chart's external mode. It suits anyone who renders manifests with `helm template` and applies them with `kubectl apply` or kustomize. She selects it in the values file:

```yaml
setup:
  enabled: false
```

In external mode she provisions the tunnel separately through the Tunnels API and creates the credential Secrets beforehand. The values `external.tunnelTokenSecretName` and `external.serverCertSecretName` reference those Secrets, one for the tunnel token and one for the server certificate. If her team issues its own certificates and does not use the setup binary, Anthropic's certificate requirements for MCP Tunnels apply.